An engineer at a home-monitoring startup receives five readings from bedside devices: pulse, two blood pressure numbers, temperature and blood oxygen. She wants each stored under a standard identifier instead of a free-text name.

LOINC codes do this, and the fhir-developer skill in Anthropic's Claude for Healthcare plugin lists common ones for vital signs. Heart rate is `8867-4`. Systolic blood pressure is `8480-6`, and diastolic blood pressure is `8462-4`. Body temperature is `8310-5`. Oxygen saturation (SpO2) is `2708-6`.

Each code goes with the LOINC system URL, `http://loinc.org`. In a FHIR Observation, the `code` field is a CodeableConcept, meaning a `coding` array plus readable `text`. The systolic reading looks like this:

```json
{"coding": [{"system": "http://loinc.org", "code": "8480-6"}], "text": "Systolic BP"}
```

For the pulse reading she puts `8867-4` in the same shape.